**Q: Where does the legal-clinic config live, and how do I change it?**

The legal-clinic plugin in Anthropic's claude-for-legal repository keeps its configuration in a plain text file you can read:

```
~/.claude/plugins/config/claude-for-legal/legal-clinic/CLAUDE.md
```

For a quick change, edit that file directly. Otherwise use one of these commands:

```
/legal-clinic:cold-start-interview --redo
/cold-start-interview --redo <section>
/legal-clinic:cold-start-interview --check-integrations
```

The first runs the full setup interview again. The second re-interviews you on a single part, which you name in place of `<section>`. The third re-checks what is connected. The skill's closing note tells professors that anything they answered during the interview can be changed.